**Who added this account?**

Omar has just inherited the platform duties at a travel booking company. Going through the Terraform setup, he finds an automated account in an Anthropic workspace and wants to ask whoever put it there what it is for.

The membership is managed by an `anthropic_workspace_service_account` resource from the Anthropic Terraform provider, which is in public beta. That resource has a read-only String attribute, `created_by_actor_id`, holding the tagged ID of the actor who created the membership. The ID takes one of two forms, `user_...` or `svac_...`.

The `svac_` prefix is the same one that appears on service account IDs such as `svac_01SDCCSbTxrXDpWc1phhtcfK`, so the creator recorded there can be a service account as well as a user. Because `created_by_actor_id` is read-only, Omar reads it from the resource and does not set it in his configuration.